The Adspirer Ads & Performance Marketing Agent, a Claude marketplace plugin, is "Built for agencies and in-house teams," in the words of its listing. Three features are named for these users: multi-account and multi-marketplace management, client reporting across the whole book of clients, and switching between brands in conversation.